**Claude Tag seems to have several ways to "clean up" a Slack channel, and I keep mixing them up. Which one loses what?**

There are three operations, each for a different goal. Removal deletes the channel's settings, sessions, and memory from Claude Tag, and you can't undo it. A channel reset clears only the settings, so the sessions and memory survive. Changing the channel's settings to turn Claude off is the operation for keeping Claude out of the channel.

Don't use removal for that last goal. A removed channel inherits whether Claude is on, such as from its Slack workspace, so Claude may answer there again. The Claude Tag API, which can perform the removal, is in beta and available only to Claude Enterprise organizations.